**A response with no member calls ends the run**

No `tool_use` block carrying `"toolset_name": "computer"` in a response is the stopping signal for an application built on the Claude API's computer use tool (`computer_toolset_20260801`). Until that response arrives, the application executes the requested actions through its handlers, gathers the results, returns them to Claude and reads the next reply. This cycle is the agent loop. You add it last, once the display, the action handlers and the code that processes tool calls are in place.